**Does Cowork ask me every time Claude wants to read a website?**

*I'm new to Cowork. Sometimes Claude just reads a page and sometimes I get a popup. Is that random?*

It isn't random. In a Cowork task that runs on your computer, Claude can fetch a web page to read it. It fetches some links without asking, and it asks you before it fetches any other link. In **Manual** mode, for example, a link you type or paste into your message is fetched without a prompt, while a link that is only in a quote added to your message gets one.

This describes the latest version of Claude Desktop. Earlier versions can differ, tasks that run in the cloud can differ too, and not every account has this prompt.